**Which energy company uses Claude for safety audits, and where does it run the model?**

That is AES, a large global energy company that Anthropic's customer case study lists as located in North America. AES uses Claude on Google Cloud to automate its internal safety audits. The case study names the product as Claude Platform and the partner as Google, which means AES reaches Claude's natural language processing capabilities through Google Cloud. AES frames the work as part of its mission of transforming the future of energy, and the case study is titled "AES accelerates renewable energy adoption with Claude on Google Cloud."